Conversations with Claude, uploaded files and usage patterns in a Claude for Education account can become accessible to the university. This is not the default state, because the person designated as Primary Owner first has to ask Anthropic support to enable access. The mechanism that delivers this user data is the data export, listed among the product's capabilities as Primary Owner Data Exports.